In the Claude API C# SDK, `OutputConfig` is the request property that holds the effort setting. Effort is nested inside it and does not exist as a top-level property of the request. An `Effort` enum value can be assigned as is, because `ApiEnum<string, Effort>` defines an implicit conversion from the `Effort` enum.

```csharp
OutputConfig = new OutputConfig { Effort = Effort.High },
```